A rule such as "never edit files under the archive folder" is useful only if each agent in a dynamic workflow run receives it. In Claude Managed Agents (beta) the workflow writes its agents' prompts, so a developer wants the rule carried into them unchanged and wants a way to confirm that it was. Searching the workflow for the rule's own words provides the confirmation. The request itself goes in the system prompt beside the rule: "state this to every agent word for word".